Freelance developer Oren changes how Claude Code works many times a day: a different model for one job, a different level of permission for the next. He wants to do it with keys, straight from the message box.

Claude Code's `Chat` context, the main chat input area, binds these mode and model actions by default:

- `chat:cycleMode` (Shift+Tab) cycles permission modes.
- `chat:modelPicker` (Meta+P) opens the model picker.
- `chat:fastMode` (Meta+O) toggles fast mode.
- `chat:thinkingToggle` (Meta+T) toggles extended thinking.
- `chat:workflowKeywordToggle` (Meta+W) dismisses or restores the `ultracode` keyword in the current prompt.

To move one of them, Oren maps a new keystroke to the action name in `~/.claude/keybindings.json`. This block makes Meta+G open the model picker:

```json
{
  "bindings": [
    {
      "context": "Chat",
      "bindings": { "meta+g": "chat:modelPicker" }
    }
  ]
}
```